`CallToolResult::error` builds a tool error result in `rmcp`, the Rust SDK for the Model Context Protocol (MCP). The example weather server's `get_alerts` tool uses it when its request to the National Weather Service API, sent by the `make_nws_request` helper, fails. The error result is returned inside `Ok`, with a text message naming the state. The tool does not return `Err(ErrorData)` for this failure.

```rust
let Ok(data) = make_nws_request::<AlertsResponse>(&url).await else {
    return Ok(CallToolResult::error(vec![ContentBlock::text(format!(
        "Unable to fetch alerts for {state}."
    ))]));
};
```